An engineer about to lower the effort level on a Claude API workload needs to know that the model takes the parameter at all, which levels exist for it, and what level and thinking behavior apply by default. None of this stays fixed between releases, and it varies by model. Guessing risks building a cost estimate on outdated behavior. The engineer reads the answers for `thinking` and `effort` from current documentation or queries the live Models API.